**Mock interview: designing a warehouse agent on Claude Sonnet 5.6**

*The agent calls a `move_pallet` function, and malformed arguments crash it. What do you add?*

No extra tool is needed. The Claude API's structured outputs build on the Messages API's own response format and tool parameter validation, holding output to a JSON schema so that a normally finished response is valid and parseable. The trouble here is in the arguments, so I would use strict tool use:

```json
{
  "name": "move_pallet",
  "description": "Call this when the user asks to relocate a pallet",
  "strict": true,
  "input_schema": {
    "type": "object",
    "properties": {
      "pallet": {"type": "string"},
      "zone": {"type": "string", "enum": ["A", "B", "C"]}
    },
    "required": ["pallet", "zone"],
    "additionalProperties": false
  }
}
```

*Why not `output_config.format`?*

That setting is JSON outputs, the other structured-outputs feature. It shapes Claude's reply, so I would reach for it if a dashboard had to parse the agent's final summary. Tool inputs are governed by `strict: true`.

*Could you drop the `additionalProperties` line?*

No. Each object in the schema has to set `additionalProperties: false`, nested ones included, and other values are unsupported.

*The warehouse exposes hundreds of operations. Can all of them be strict?*

One request to Claude Sonnet 5.6 or Claude Opus 5.6 allows at most 256 strict tools, so I would count them per request.

*Some tools come from an MCP server. Any risk?*

Yes. An MCP server's schema can contain keywords outside JSON Schema, as can schemas built with Pydantic's `json_schema_extra` or Zod's `.meta()`. The SDKs pass those keywords through in strict tools and raw schemas, and both 5.6 models return a 400 for them.